**Questions and answers on connectors for Anthropic's sales plugin**

*What are the connector categories?*
The README of the sales plugin in Anthropic's knowledge-work-plugins repository gives examples in five categories: CRM, email and calendar, call recorder, data enrichment and chat. The plugin's CONNECTORS.md file lists every included server and other options.

*Which products serve as examples?*
HubSpot, Close and Salesforce are the CRM examples, enabling opportunities, accounts, contacts and record updates. Gmail, Google Calendar, Calendly and Microsoft 365 handle customer threads, drafts, meetings and booking. Gong, Fireflies, Zoom and Otter.ai are call recorders that supply transcripts and call history. Clay, ZoomInfo, Apollo, Lusha and Crunchbase provide company and contact data. Slack and Microsoft Teams offer team context and summaries posted to channels.

*Which tasks draw on which tools?*
Call summaries use the call recorder, email, CRM and chat. Call prep uses calendar, CRM, email and the call recorder. Account research relies on data enrichment and the CRM, while outreach drafting uses email, CRM and sales engagement. Booking a meeting takes the calendar and the CRM. Pipeline review, forecasting and CRM updates use the CRM alone.

*Can a seller sign in to Salesforce straight away?*
Not until an admin acts. Salesforce is included, as is Microsoft 365 (Outlook, Teams, SharePoint), but the organization's admin enables each one in Claude before people can sign in. For Salesforce, that work includes setting up the organization's Salesforce app.